A missing `delivery` object, the object that says how a message arrived, is not proof of human authorship in a Compliance API remote session transcript (Claude Enterprise only). A `user` message without one may still come from something other than a person. It can be a post that an app made through a person's Slack account, or it can be an answer from Claude in that person's own session.